Files can leave a Claude Managed Agents (beta) sandbox even when its network is restricted to a short list of hosts. Hostile instructions in a third-party tool's output, a fetched page, a repository file or other untrusted input (a prompt injection) could lead to a package publish or a `git push` aimed at one of those hosts, authenticated with any credential in the command. This is possible because the environment grants access by host rather than by operation. Only Go's module services behave differently, taking just some `GET` and `HEAD` requests.